**What a Claude cache breakpoint covers**

A cache breakpoint in a Claude request, set with `"cache_control": {"type": "ephemeral"}` on a block, causes prompt caching to store the work done for everything up to that point. Content that comes after the breakpoint is not part of what it caches. The stored work has a strict condition for reuse: a follow-up request reads from the cache only when its content up to and including the breakpoint is identical to what was cached. A change anywhere in that stretch means that this cached work is not used.